**Is connecting Claude to business systems with Workato mainly a sales thing? I work in finance and sit next to HR, and I can't picture how we'd use it.**

It isn't limited to sales. Anthropic's case study on Workato says Workato customers connect Claude to their business systems across every major function, and it names both of yours. Finance teams validate invoice data and move approved transactions into their ERP system, which saves hours of manual data entry. HR departments use the connection to manage routine requests, with PTO approvals, onboarding steps and employee data lookups given as examples. Workato Enterprise MCP, the company's set of managed connections, is what links Claude to those systems.